**Putting a participant's video on the page with the Zoom Video SDK for Web**

Showing someone's video in the DOM takes a user ID, a quality and, optionally, an element. The `Stream` media object in the Zoom Video SDK for Web does this through `attachVideo`, whose promise resolves to one `VideoPlayer`. Taking the video away again needs only the user ID, plus the optional element. Code that handles this step should expect either one `VideoPlayer` or an array of them, because that union is what `detachVideo` resolves to.

```typescript
stream.attachVideo(userId, quality, element); // Promise<VideoPlayer>
stream.detachVideo(userId, element);          // Promise<VideoPlayer | VideoPlayer[]>
```